To see which cases improve over time, the developer of a Claude-based email triage tool pastes scores into a spreadsheet after every eval round. One column no longer matches the raw results, and she is about to make her runner write the table itself.

The `/claude-api hillclimb` workflow, a loop of eval runs and app changes, already produces this cross-round view as `trajectory/scores.tsv`. It has one row per case and one column per round. Each cell is that case's mean score on the primary metric, so reading across a row follows one email through every version.

The runner doesn't write this file. The report builder derives it from the `results.jsonl` files, which hold one line per case per repetition for each round, and the full and lite builders do so identically. Being derived from those results, the table can't drift from them. Her runner only needs to supply the result rows.